`model:`, `max_tokens:` and `messages:` are the three keyword arguments that the Anthropic Ruby SDK quickstart hands to `client.messages.create` for a single-turn Claude API request. The first picks the model, here `claude-opus-5-6` through its Ruby constant. The second is set to 1000. The third is an array of hashes, one per message, each keyed by the symbols `role:` and `content:`. The receiver, `client`, comes from `Anthropic::Client.new`.

```ruby
require "anthropic"

client = Anthropic::Client.new

message = client.messages.create(
  model: Anthropic::Model::CLAUDE_OPUS_5_6,
  max_tokens: 1000,
  messages: [{role: "user", content: "Name three uses for leftover rice."}]
)
```